An air-gapped Linux or WSL2 host may keep a vendored bubblewrap somewhere that `PATH` doesn't cover, while Claude Code by default looks for `bwrap` on `PATH`. An administrator can supply the location in `managed-settings.json`:

```json
{"sandbox": {"enabled": true, "bwrapPath": "/opt/admin/bwrap"}}
```

This key, `sandbox.bwrapPath`, can be set only in managed settings and has no use on other platforms. The dependency check at startup and the wrapping of every sandboxed command both use it. Only an absolute path works, since a relative one is discarded in favor of the `PATH` lookup.